**No SCM connector metrics on my Claude Code self-hosted orchestrator. Broken?**

Check whether `--scm-connector-host` is set, because both SCM connector series are absent without that flag. With it set, the orchestrator serves these two:

- `claude_code_self_hosted_orchestrator_scm_connector_connected` is `1` when the connector's WebSocket is open and `0` while it is dialing or backing off.
- `claude_code_self_hosted_orchestrator_scm_connector_requests_forwarded_total` is the cumulative count of HTTP requests proxied to the configured SCM host since process start.

A closed connection therefore shows up as `0` rather than as a missing series. The orchestrator is the optional autoscaling process that starts runners as sessions queue in Claude Code self-hosted environments, which are in public beta on Team and Enterprise plans.